A study nurse reviewing a draft protocol notices that the chosen grading table will not list every complaint a participant might bring in. He wants fallback wording for how bad such an event was.

The NIH/FDA protocol template in the clinical-trial-protocol skill (Anthropic's anthropics/healthcare repository) offers example text, to be customized as needed, for adverse events not included in the protocol-defined grading system. It has three levels:

- **Mild**: the event requires minimal or no treatment and does not interfere with the participant's daily activities.
- **Moderate**: the event results in a low level of inconvenience or concern with the therapeutic measures, and may cause some interference with functioning.
- **Severe**: the event interrupts usual daily activity and may require systemic drug therapy or other treatment. Such events are usually potentially life-threatening or incapacitating.

Events that the protocol's own grading system covers are graded with that system.